**An agent that reads screens and clicks through old software**

A property-management vendor has a desktop program with no export function. Staff copy records out by hand. A developer wants an agent that looks at the screen and operates the program over long stretches.

Claude Opus 5.6 is the model to consider first. Its model ID is `claude-opus-5-6`, and it is built for long-running agentic coding and knowledge work. It is the suggested starting point for complex agentic coding and enterprise work, a category whose examples include computer use and vision-heavy workflows, both of which describe this project. The other examples are multihour autonomous coding agents, large-scale refactoring, and complex systems engineering.

Claude Opus 5.6 is also where most workloads start. The developer can implement with `claude-opus-5-6` and then evaluate whether its performance on the real program meets the requirements.